`review-responses/` is the folder of an Enterprise Frontier Safeguards (EFS) bucket where a customer writes its responses to review cases. Writers need `s3:PutObject` on `review-responses/*`, along with `kms:GenerateDataKey` and `kms:Decrypt` on the bucket's key. Responses must be stored with the bucket's default encryption, since one encrypted under a different KMS key is unreadable to Anthropic. No role that Anthropic assumes is able to write, change or delete these responses.